**Troubleshooting: fallback is configured, but the Claude API still returned a refusal**

*Symptom.* Your application uses fallback, which retries a declined request on another model, yet a response arrives with `stop_reason` equal to `refusal`.

*Approach.* Look in the response for the cause. Then, provided the refusal's category permits it, run the retry on another model from your own code. The five likely causes below are ordered from most to least common.

1. **All of the models declined.** What you receive is the refusal from the final model tried, and the `model` field tells you which one that was.

2. **The category is one that server-side fallback excludes.** Certain refusal categories are never retried by server-side fallback, so those refusals reach you regardless of your setup.

3. **Default routing had no model to use.** When server-side fallback is set to `"default"`, some categories come with no recommended model, and the request has nowhere to go.

4. **The fallback model was unable to run.** If it was rate limited or overloaded, `stop_details.recommended_model` contains a model name. Other circumstances can also keep a fallback from running.

5. **This particular request went out without fallback.** Retry handlers, background workers, and subagents are typical senders of such requests. The client-side fallback middleware covers calls to the beta Messages methods and nothing else.

*Telling them apart.* The `model` field is the evidence for cause 1, the refusal category bears on causes 2 and 3, and `stop_details.recommended_model` bears on cause 4. Cause 5 sends you back to the code path that made the call.